A solutions architect is sketching the request path for a new backend that sits in front of the Zoom API. She has a list of things to verify before any call goes out and needs to decide what comes first.

The authorization decision flowchart in the authorization-patterns reference of the partner-built Zoom plugin for Claude (`anthropics/knowledge-work-plugins`) sets an order of four checks for an incoming request:

1. Is a token present?
2. Is the token valid?
3. Does it have the required scopes, meaning the OAuth permissions the operation needs?
4. Does it have resource access?

A "no" at any check ends the request with an error response: 401 for the first two checks and 403 for the last two. The operation executes only when all four pass. The flow is an implementation pattern for her own application, not one of Zoom's internal authorization mechanisms.